**Q: Long agent runs on Claude Managed Agents: do I have to wire up caching and compaction myself?**

The harness already includes them. In Claude Managed Agents, which is in beta, the harness is the pre-built agent layer that runs Claude on managed infrastructure, and it supports built-in prompt caching and compaction along with other performance optimizations. Their purpose is to keep agent outputs high in quality and efficient to produce.

For a developer planning a task that runs through many tool calls, this means prompt caching and compaction arrive as part of the product, alongside the agent loop, tool execution and runtime that Managed Agents also provides.